**How to review and change who can access a Confluence Cloud space**

These steps use endpoints documented by the confluence-api skill in Anthropic's claude-tag-plugins repository. Paths are relative to the site's `/wiki` root.

1. **List the current grants.** Call `GET /api/v2/spaces/{id}/permissions`. Every result pairs a principal (who holds the permission) with an operation (what is allowed):

   ```
   {principal:{type,id},operation:{key,targetType}}
   ```

2. **Look up the people involved.** User details come from the v1 API. `GET /rest/api/user` returns one user given an `accountId` parameter. For several at once, `GET /rest/api/user/bulk` accepts `accountId` as a comma-separated list.

3. **Work out group membership.** Two directions are available in v1. `GET /rest/api/group/{groupId}/membersByGroupId` lists who is in a group, and `GET /rest/api/user/memberof` with an `accountId` lists the groups a given user belongs to. `GET /rest/api/group` lists the groups themselves.

4. **Find a user by name if needed.** `GET /rest/api/search/user` takes a `cql` parameter, written in Confluence's CQL search syntax, for example `user.fullname ~ "jane"`.

5. **Grant a permission.** Granting goes through v1 and addresses the space by its key: `POST /rest/api/space/{key}/permission`. The body names a subject and an operation:

   ```
   {"subject":{"type":"user"|"group","identifier"},
    "operation":{"key":"read"|"create"|...,"target":"space"|"page"|"blogpost"}}
   ```

6. **Revoke a permission.** Send `DELETE /rest/api/space/{key}/permission/{id}`.

The field names differ between reading and writing. The v2 listing uses `principal`, `id` and `targetType`, while the v1 grant body uses `subject`, `identifier` and `target`.